To debug a wine shop's pairing advisor, an engineer looks for a flag showing that a web lookup has not happened yet, and finds none. The Claude API provides no such marker. In a response with `stop_reason: "tool_use"`, a waiting server tool call (one that the API runs) is a `server_tool_use` or `mcp_tool_use` block with no result block, like this one:

```json
{
  "type": "server_tool_use",
  "id": "srvtoolu_01HxbWnMRmbWyMfUtJKC45rA",
  "name": "web_search",
  "input": { "query": "wine pairing for lamb" }
}
```

Once the server tool runs, its result block, such as `web_search_tool_result`, holds that call's `id` in its `tool_use_id` field. Matching the two values tells the engineer which calls have run. With programmatic tool calling, a `code_execution` block lacking a result has already started and is paused until it receives the application's `tool_result` blocks.